**Q: Am I right that the planner side of Infor Industry AI for Claude gives reasons and possible fixes for at-risk manufacturing orders, beyond simply flagging them?**

You are right. The `m3-production-planner` component of the Infor Industry AI for Claude plugin runs the production planner's work in Infor M3. It identifies which manufacturing orders (MOs) are at risk and says why. The Claude marketplace listing names four kinds of cause: material, semi-finished goods, competing MOs and capacity. For each at-risk order, the component offers options to fix it. According to the listing, the plugin works on live M3 data, holds every change behind an explicit yes, and requires the M3 connector (M3 BE MCP).